**Q: New to the Admin side of Claude Platform. I see a Workspace setting named `safeguards_storage`. Which value goes with zero data retention, and does the Java SDK know about it?**

The value is `none`. Version 3.25.0 of the Anthropic Java SDK (anthropic-sdk-java), released on 2026-12-18, added `none` to the Workspace `safeguards_storage` setting for zero data retention. Because that release is the one that introduced the value to the SDK, use 3.25.0 or a later version when your Java code works with it. Check the version your build resolves, and upgrade if it's older than 3.25.0.